**One version, two requests: metadata versus content in the Plugins API**

The Plugins API for Claude Enterprise offers two `GET` requests that point at the same plugin version:

```
GET /v1/organizations/plugins/{plugin_id}/versions/{version}
GET /v1/organizations/plugins/{plugin_id}/versions/{version}/content
```

The first looks up the version's record. The second downloads its files as an archive, which is how a reviewer inspects what the plugin contains. Both are authorized by an Enterprise Admin API key with the `read:plugins` scope, a scoped key that the organization's primary owner creates.

The requests diverge when the organization uses a customer-managed encryption key and that key is unavailable. The key encrypts the version's files and five of its fields: `display_name`, `description`, `manifest_version`, `release_notes`, and `components`.

| | Version record | Version content |
| --- | --- | --- |
| Encrypted part | Five fields | The files |
| Typical result without the key | Succeeds, with the five fields `null` and the others as usual | `400` with `cmek_key_disabled` or `cmek_key_network_blocked` |
| Can also return `503` | Yes | Yes |

A successful lookup therefore says nothing about whether the download will work. A review tool that uses the lookup as a pre-check will pass that check and then fail at the archive step.

The last table row extends beyond these two requests. Lists, creates, version creates, served-version changes, and library-marketplace deletes may also meet `503` during the outage, so error handling that only inspects `400` responses is incomplete. File review can continue once the key is restored.